**Claude Platform on AWS: I have the Admin role in Claude Console, so I figure IAM permissions only matter if I script it. True for enabling the Compliance API?**

False. There are two ways to enable it, and the IAM requirement is the same for both:

- Open the Claude Console with the Admin role and turn on the **Compliance API** toggle on the Compliance page.
- Call Update Compliance Settings with AWS credentials.

Whichever you choose, your IAM principal needs the `UpdateComplianceSettings` action on `Resource: "*"`. The Admin role alone doesn't cover the toggle route.

Setup ends once the Compliance API is enabled. Claude Platform on AWS organizations create neither a Compliance Access Key nor an Admin API key.